Yesterday a product designer got a useful explanation from Claude during a Claude Academy lesson. Today he scrolls through his conversations in Claude looking for it, finds nothing, and thinks something failed to sync.

Nothing failed. He used Claude in Claude Academy, which his Team organization allows through the Claude in Academy setting (also offered on Enterprise plans). Questions and answers there aren't saved to chat history, either in Claude Academy or in Claude. They also aren't added to memory, and they aren't used to train models. They are, however, kept for a limited time for safety.

Since no chat history holds these exchanges, he should copy an explanation into his own notes when he wants to keep it, or click "Ask Claude" in the lesson and ask again.